**Is the Rate Limits API read-only?**

*My understanding was that Claude's Rate Limits API only reports numbers and that workspace limits have to be edited by hand in the Console. Our provisioning scripts would love to do it instead.*

Your scripts can do it. The Rate Limits API, which requires Admin API credentials, both sets and clears workspace rate limits. Send a `POST` request to:

```
/v1/organizations/workspaces/{workspace_id}/rate_limits/{rate_limit_id}
```

The path names two things: `workspace_id` picks the workspace, and `rate_limit_id` picks one rate limit group, such as a model group whose models share limits. Each request addresses a single group, and the same endpoint handles setting an override and removing one. Setting workspace rate limits isn't available on Claude Platform on AWS.